**Getting a read path or domain allowed when your organization locks the Claude Code sandbox**

Suppose you need a path or domain that you listed in `allowRead` or `allowedDomains`, but your organization's managed settings honor only their own entries. The route is your administrator, who can put the path or domain in the managed settings. You will still see a notice afterward for as long as your own file keeps those entries. That notice is Claude Code's warning about sandbox allow entries ignored under a managed lock (`allowManagedReadPathsOnly` or `allowManagedDomainsOnly`), and acting on it is optional.